etoro's review process, as described in Anthropic's case study, applies to both code and agents. Code merges through human review, and automated code review checks each pull request for gaps against the spec. Agent changes run through a gated lane, so nothing takes effect without approval. New agents are code in etoro's repository, which the engineering team signs off through a pull request that must pass CI (continuous integration). Every production deploy also needs agents to test the release. An agent's memory stays more fluid, since it changes as the agent works.